A US patent associate is handed a dispute touching Germany, China, Japan and Europe's unified patent court, and needs to know where her home-country habits will mislead her.

The infringement-triage skill in Anthropic's ip-legal plugin (claude-for-legal repository) lists differences for each, to show why the US claim chart does not transfer:

- Germany has utility models (Gebrauchsmuster), the Schneidmesser/Kunststoffrohrteil questions for the doctrine of equivalents (DOE), and bifurcated validity/infringement proceedings.
- China has utility models (shiyong xinxing), CNIPA examination and different claim construction.
- Japan has utility models, JPO examination and a narrower DOE.
- Europe's unified patent court has UPC procedure as of 2023.

With these jurisdictions in scope, the skill has Claude flag the issues a US analysis surfaces while saying that the infringement and validity calls require jurisdiction-specific review.